Must you unlink a customer who approved your app without `offline_access`? In Claude Platform Linked billing (beta), you don't have to. Approving again replaces the customer's existing connection between their Claude organization and your user profile, and it produces a refresh token. For that token to be issued, the approval has to cover `billing:attribution offline_access`, and the app needs its **Offline access** setting turned on.